**Three events that lengthen a plugin's history**

A build script calls the Plugins API, an administrator uploads files in claude.ai, a connected Git repository synchronizes: in a Claude Enterprise organization, each of these leaves one more entry in a plugin's history. None of them rewrites content that was stored before. The entry that each upload produces is called a version, and it is immutable, so changed plugin files always arrive as a new version next to the earlier ones.